# SEP-2149: Governance for MCP's Collaborative Groups

The Model Context Protocol (MCP) community records proposals as SEPs (Specification Enhancement Proposals). SEP-2149, titled "MCP Group Governance and Charter Template", is of type Process. David Soria Parra and Sarah Novotny are its authors, David Soria Parra is also its sponsor, and it was created on 2025-01-15.

## Purpose

MCP has two kinds of collaborative group, Working Groups (WGs) and Interest Groups (IGs). Community members had reported that delegation of authority was unclear and that processes varied from one group to the next. SEP-2149 answers that feedback with shared governance rules and a standardized charter template for both group types.

## Structure

The specification divides into two parts:

1. **Group Governance** contains the rules binding all WGs and IGs. Expectations are lighter for IGs where appropriate.
2. **Charter Template** is the structure that each group fills in to record its own mission, scope, leadership and operations.

The first part is common to every group, while the second produces a different document for each one.

## Relationship to SEP-2148

SEP-2149 accompanies SEP-2148, the MCP Contributor Ladder. That proposal defines four org-wide roles: Member, Maintainer, Core Maintainer and Lead Maintainer. SEP-2149 refers to these roles throughout, and it recognizes taking part in a WG or IG as a pathway to advancing on the ladder.

## Status

SEP-2149 is Final. It is preserved as a historical record of the design as accepted, which means that changes made after finalization do not appear in it. Authoritative requirements are found in the current MCP specification and its changelog.